**Q: We enabled usage credits on our Claude plan a while ago. I figured the best I can do now is set a really low cap. Can they actually be turned off for good?**

You don't have to settle for a low cap. Owners and Primary Owners of Team and seat-based Enterprise plans can disable usage credits entirely.

Usage credits are what allow members to keep using Claude, Claude Cowork and Claude Code after reaching their seat's included usage limit. With them disabled, members of the organization can't continue working once they hit their usage limits, and they have to wait for those limits to reset.